`StartShareWithPreviewEnabled` starts a virtual screen share in the Zoom plugin's Windows Meeting SDK guide "Send Raw Data". The method belongs to `IMeetingShareController`, which the code obtains from `meetingService->GetMeetingShareController()`. Its argument is the app's implementation of `IZoomSDKShareSource`, the interface for sending custom share content; the guide's class for this is `ZoomSDKShareSource`.

```cpp
IMeetingShareController* shareCtrl = meetingService->GetMeetingShareController();
ZoomSDKShareSource* shareSource = new ZoomSDKShareSource();
shareCtrl->StartShareWithPreviewEnabled(shareSource);
```